A network engineer at a port authority enters a short list of two network hosts on her organization's Config page in Claude for Government. She assumes that they will be appended to the six hosts that the tenant had listed. Afterwards, only her two are in effect.

The setting is a simple value, the kind that most Config settings have. A simple value is replaced at each level of the chain (Anthropic default, tenant, tenant-wide group, organization, organization group), and the most specific level that set it wins. Lists of values such as network hosts follow this rule too: a lower level's list replaces the list above it rather than merging with it.

To keep the tenant's six hosts along with her own, she enters all eight in the organization's list under **Settings > Config**.